A host that unpacked Agent Skill archives from Model Context Protocol (MCP) servers would be open to attack from any connected server if it mishandled a single hazard. The hazards include device nodes and other non-regular entries, setuid and setgid bits, path traversal, decompression bombs, links that escape the skill directory, and case or Unicode-normalization collisions that quietly replace `SKILL.md`. Serving each file as its own resource presents nothing similar. The Core Maintainers judged this risk out of proportion to the gain, which is one of two reasons archive distribution left the Skills Extension, SEP-2640 (created 2026-04-23).